**To save effort, can I set `subject_prefix` to `system:serviceaccount:*` in my Anthropic federation rule and be done with it?**

That value opens access to the whole Kubernetes cluster. In Workload Identity Federation for the Claude API, a federation rule's `subject_prefix` is matched against the token's `sub` claim, which has the form `system:serviceaccount:<namespace>:<service-account>`. A trailing `*` makes it a prefix match, so `system:serviceaccount:*` fits every service account the cluster has. Any pod could then get a federated Anthropic token. Name the exact workload instead, for example `system:serviceaccount:inference:inference-worker`, which identifies the `inference-worker` service account in the `inference` namespace.